A product manager named Devon dislikes starting a long job by typing a request and crossing his fingers. He wants to state the finish line up front and have something check the work against it.

Claude Managed Agents offers outcomes for this: the developer describes what done means, supplies a rubric, and lets the platform grade. In Act 3 of the research-desk workshop (Anthropic's cwc-workshops repository), TODO(workshop-6) in `src/lib/sessions.ts` kicks off each analyst session with a `user.define_outcome` event. The event carries three things: the task description, the rubric text, and `max_iterations`.

The workshop says this replaces "send a message and hope" with "declare what done looks like and let the grader hold the line." Once Devon's developer fills in the stub, analyzing a ticker starts from that outcome event.